Users of Nadia's contract-reading app open a long document, spend half a minute typing a question, press enter, and then watch an empty screen before the answer begins. She notices that the app does nothing at all during the typing.

The wait she wants to shorten is time-to-first-token, the delay before the first piece of a response arrives. Speculative prompt caching targets it by warming the cache speculatively while users are still formulating their queries. The Claude Cookbook shows the technique in "Speculative prompt caching", a May 2025 recipe listed under Responses at platform.claude.com/cookbook. In Nadia's app, the typing period is the window in which to warm the cache. When she estimates costs, she should check the model that she uses, because the price of a cache read differs by model.